`"toolset_name": "computer"` appears on Claude's computer use calls and must be echoed on the results as well. In `computer_toolset_20260801`, any `tool_result` that answers a member tool (a single action such as `type` or `zoom`) has to include it. The Claude API rejects a result that leaves the field out, and it also rejects one naming a toolset different from the one on its `tool_use` block. A valid result looks like this:

```json
{
  "type": "tool_result",
  "tool_use_id": "toolu_01Ppr3sZ3TnE9m6VUu4RyH2K",
  "toolset_name": "computer",
  "content": [{ "type": "text", "text": "OK" }]
}
```